**The `page` parameter of List External Keys**

`page` is an optional string query parameter on the Claude API's beta List External Keys endpoint. It takes the opaque cursor that an earlier response returned in its `next_page` field, and the endpoint answers with the page that follows. A cursor is a token marking a position in the results. It is not a page number, so it is passed back exactly as received. Below, `$NEXT_PAGE` holds that cursor.

```bash
curl "https://api.anthropic.com/v1/organizations/external_keys?page=$NEXT_PAGE" \
    -H 'anthropic-version: 2026-10-21' \
    -H "Authorization: Bearer $ANTHROPIC_API_KEY"
```